# Design note: schemas for an MCP event type

This note concerns an MCP server that offers `email.received` through the Events extension (SEP-3415, created 2026-10-05, Final; protocol revision `2026-07-28` and later).

**Arguments.** Clients subscribe with a name and arguments, and the event type's `inputSchema` is the JSON Schema those arguments must satisfy. The pairing copies `inputSchema` and `arguments` on tools.

```jsonc
"inputSchema": {
  "type": "object",
  "properties": {
    "from": { "type": "string", "description": "Glob pattern for sender address" },
    "subject_contains": { "type": "string" },
    "redact_pii": { "type": "boolean", "default": false, "description": "Strip PII from event payloads" },
  },
}
```

Two kinds of argument appear above. `from` and `subject_contains` are filters, which reduce the set of events delivered. `redact_pii` is a transform, which alters the payload of an event. A server may also accept any other configuration it defines. Where an argument should also appear in an HTTP header, its property MAY be annotated with `x-mcp-header`, the same annotation that tools use.

**Planning for change.** A client may keep a subscription long after it read `events/list`, so both `inputSchema` and `payloadSchema` (the schema for delivered `data`) SHOULD grow additively while the name is in use:

* Adding an optional field is permitted (MAY).
* Removing, renaming or retyping a field such as `from` SHOULD NOT happen.
* An enum SHOULD NOT lose values.
* Arguments that were once accepted SHOULD NOT become invalid through a stricter `inputSchema`. In webhook delivery, the client's refresh of its subscription re-sends them, and the call would fail with `InvalidParams`.

**When compatibility cannot be kept.** The incompatible version SHOULD get a new event name. The server offers it next to `email.received` for a migration period and removes the old name afterward.